Release milestones in SEP-3398, the Model Context Protocol (MCP) process proposal accepted on 2026-10-14, are expressed in calendar months before a specification release. Half-month intervals are included, such as soft freeze at 2.5 months and SDK beta at 1.5 months. These offsets set planning targets only. The exact dates and deadlines for a cycle are defined by its published release calendar.